Structured outputs take the place of assistant-message prefills, where applicable, when Claude API code is moved to a newer Claude model. If your requests prefill the assistant message, meaning your code writes part of it, expect that pattern to be converted wherever structured outputs apply. The `claude-api` Agent Skill names this step prefill replacement and runs it as part of `/claude-api migrate`.